To have its Claude Platform data encrypted under a key kept in its own key management service, an organization uses a customer-managed key. The option isn't tied to one storage location. It can be paired with Enterprise Frontier Safeguards (EFS), a beta offering in which eligible organizations supply a bucket in their own cloud account, or with Anthropic-managed storage, in which Anthropic stores encrypted copies of the workspace's prompts and responses.